Keeping end customers apart from internal use takes a different form in two cases under Enterprise Frontier Safeguards (EFS). Normally your customers are served from an external organization. In these cases a dedicated project or account does the job, and promptable and non-promptable offerings may both run in it. Use a separate project with Claude Models on Google Cloud (Google managed), and a separate account with Amazon Bedrock.